**Q: My Zoom Meeting SDK integration runs perfectly on my laptop and breaks once deployed. A teammate thinks the production server's clock could be to blame. Is that actually plausible?**

Your teammate has named one of the two common causes. For a Zoom Meeting SDK integration that works locally but not in production, the Meeting SDK Signature Playbook in the partner-built Zoom plugin for Claude points to clock skew on the production server and to different environment variables or a different secret. Signatures are generated server-side and carry time fields such as `iat` and `exp`, so the server's time matters. Compare production's configuration with your local one as well, because a wrong secret is a listed cause of "Invalid signature".